**Letting the caller choose human-readable or machine-readable output**

One MCP tool can serve both people and programs if the caller picks the format. The `example_search_users` sample in the mcp-builder Node/TypeScript guide (anthropics/skills repository, v1 of `@modelcontextprotocol/sdk`) offers 'markdown' for humans and 'json' for machines, and it falls back to Markdown when no choice is given. The two values live in an enum named `ResponseFormat`, and the Zod input field that carries the choice is `response_format`.

```typescript
response_format: z.nativeEnum(ResponseFormat).default(ResponseFormat.MARKDOWN)
```